Before a quarterly call, an advisor half remembers that the client mentioned something about a child's sport and sounded unhappy about a recent statement, but he can't place when. The Relationship Signals part of the prep document from the `/pre-meeting` skill, in Anthropic's Claude for Financial Advisors plugin, collects this kind of detail.

It has three entries. Concerns records anything suggesting concern or dissatisfaction. Life events and upcoming personal dates covers birthdays, anniversaries, family milestones, health, a job change or a home purchase. Personal talking points offers openers; the template's example is "kid swimming for Stanford — ask about the meet". Every entry cites where it came from, such as a meeting date or ID from the meeting-intelligence tool or a CRM field, so he can trace it. Concerns and life events read "none noted" when there are none.